**Choosing a number for a custom error**

Olu maintains a library for building Model Context Protocol (MCP) servers and wants a dedicated error for "quota exhausted". He sees that `-32010` and `-32050` both look unused and is about to pick one of them.

Neither is open to him. The 2026-07-28 revision of the MCP specification defined an error code allocation policy that partitions the JSON-RPC server-error range in two:

| Range | Status |
|---|---|
| `-32000` to `-32019` | Legacy: existing SDK usage is grandfathered, no new codes |
| `-32020` to `-32099` | Reserved for the MCP specification |

`-32010` falls in the legacy part, where codes that SDKs already use may stay but new ones are not allowed. `-32050` falls in the part reserved for the specification, which holds codes such as `UnsupportedProtocolVersion` at `-32022`. Olu drops both candidates and leaves this range alone.